The Quick Start in `zoom-general`, a skill of the partner-built Zoom plugin for Claude in the anthropics/knowledge-work-plugins repository, walks through creating a Zoom app in five steps:

1. Go to marketplace.zoom.us.
2. Click **Develop** → **Build App**.
3. Select an app type.
4. Configure OAuth and scopes.
5. Copy the credentials to your application.

For the third step, it points to the skill's `references/app-types.md` file, a decision guide for app types.